Roof photos from drones feed a Claude-based inspection tool. In its eval report, small close-ups show up on the page, while the full-resolution panoramas appear only as links. The developer wonders whether the large files failed to attach.

They didn't fail. The full report of the `/claude-api hillclimb` workflow treats attachments (files referenced from a result row or trace turn) by size. Files under about 2 MB are inlined into `report.html`. Larger ones stay as download links so that the report doesn't balloon.

Both photos are declared the same way on the `results.jsonl` row, and only file size changes the outcome:

```json
"attachments": [{"kind":"image","ref":"baseline/inputs/case_8.png","alt":"roof panorama"}]
```

A 600 KB close-up is embedded, and a 9 MB panorama is reached through its link. The threshold concerns the full report only, since the lite report renders no artifacts at any size.